A backend developer, Oren, pasted the secret for one of his company's callback registrations into the wrong chat channel. He wants a fresh secret, and his first idea was to delete the registration and create it again.

The Anthropic Go SDK has a dedicated beta method for the job: `client.Beta.Organization.Webhooks.RegenerateSigningSecret`. It regenerates the signing secret of an existing organization webhook endpoint, which Oren identifies by its ID string:

```go
var body anthropic.BetaOrganizationWebhookRegenerateSigningSecretParams
secret, err := client.Beta.Organization.Webhooks.RegenerateSigningSecret(ctx, webhookEndpointID, body)
```

The arguments are a context, the `webhookEndpointID` and a body of type `anthropic.BetaOrganizationWebhookRegenerateSigningSecretParams`. Underneath, the SDK calls POST /v1/organizations/webhooks/{webhook_endpoint_id}/regenerate_signing_secret. The result that Oren receives, together with an error value, is an `*anthropic.BetaOrganizationWebhookEndpointSigningSecret`.